**Q: What's this `resumption` object with a token in my `message_delta` event? I thought one request always meant one turn.**

That stops being true once you enable Resumable Messages, a Claude API beta (header `resumption-2026-10-08`) for models such as `claude-opus-5-5` and `claude-sonnet-5-5`. A single turn can then run across several requests. When a response pauses at `max_tokens` or the server timeout, streaming or not, it can return a resumption token, and a later request picks the turn up. On a stream, the token arrives in `message_delta`:

```sse
event: message_delta
data: {"type": "message_delta", "delta": {"stop_reason": "max_tokens", "stop_sequence": null, "stop_details": {"type": "max_tokens", "resumption": {"type": "available", "token": "Er0BCkYIBxgC..."}}}, "usage": {"output_tokens": 32768}}
```

Resume only when the type is `available`, because other types exist and new ones can be added. The resuming stream sends the incomplete block again from its start, and it marks deltas that the paused response already returned with `"replayed": true`.